Every row in a product manager's dashboard mockup shows the same dummy name and the same dummy number, and he wants the screens to look believable before a stakeholder demo. The mockup lives in Sketch. According to the Sketch listing on the Claude marketplace, users of Sketch's MCP server can work with Claude to "Replace placeholders with lifelike data, or even pull from real data sets". That gives him two options: content that looks realistic, or content drawn from actual data. The MCP server is built in to the Sketch Mac app and works with any open document, so he opens the dashboard file, presses S, types "MCP" in the command bar and selects "Start MCP Server".